**A delayed passenger asks for a birthday poem**

Stuck in a terminal, a passenger opens a low-cost airline's in-app assistant, which runs on Claude, and asks whether her connection still works. Then, bored, she asks for a birthday poem for her brother. The airline's developers are deciding how the assistant should treat each message.

Claude Platform classifies offerings as promptable or non-promptable by what end customers can do. A typical airline support assistant takes questions in the customer's own words and is still non-promptable, for the reason of limited output. Three behaviors make up that limit. Answers draw only on the airline's flight data, its policies, and the customer's bookings. Each answer is checked against those sources before it is displayed. Other requests are declined. To match this design, the app answers the connection question from flight and booking data, verifies the reply before showing it, and turns down the poem.